The onboarding guide for a home-renovation estimator includes a step telling customers to pick their organization on Claude's approval page. In testing the login, that choice never appears.

The step doesn't apply. With signing in with Claude (in beta), a request that has only sign-in scopes (`openid`, `email`, `profile`, `offline_access`) and no `connection_type` needs no organization, so the approval page doesn't ask for one. Every other request, including those for Linked billing, needs one of the person's Claude organizations. If the estimator later adds Linked billing, that flow will require one.

The missing picker doesn't mean that everyone can get in. The app's **Who can link** setting can still limit sign-in to members of the developer's own organization, so an estimator meant for outside customers should check that setting.